# How a Developer API key reaches the Claude API

A Developer API key is a secret created in the Claude Console and sent with each request to Claude. How it travels depends on the tool that makes the call.

The Claude SDK and the CLI both look in one place, the `ANTHROPIC_API_KEY` environment variable. With the Python SDK, constructing a client with no arguments is enough to pick it up. A program that fetches its key from a secrets manager can hand it to the constructor through `api_key`:

```python
client = Anthropic()  # reads ANTHROPIC_API_KEY
# Or pass a key that you load from a secrets manager:
# client = Anthropic(api_key=key_from_your_secrets_manager)
```

Code that speaks HTTP directly has to set a header itself. The key goes in `Authorization`, following the word `Bearer`:

```http
POST /v1/messages
Authorization: Bearer YOUR_API_KEY
anthropic-version: 2026-10-21
content-type: application/json
```

The legacy `x-api-key` header is an alternative carrier for the same key. A request should have one of these two headers and not both.

Whichever route the key takes, three places are off limits for it: source control, client-side code, and prompts. A secrets manager is where it should be stored. Keys should be rotated on a schedule, and a key suspected of having leaked should be disabled or deleted.